`anthropic_beta_claude_tag_slack_workspace` is a resource in the Anthropic Terraform provider, which is in public beta and is installed from the source address `anthropics/anthropic`. One instance of the resource represents a Slack workspace that the organization has connected. The connection may be the workspace's own, or it may come through the workspace's Slack Enterprise Grid. The provider's documentation describes the resource as holding the settings that the workspace stores or, with `include_inherited`, the settings that apply in it.